**FactSet AI-Ready Data in the Claude marketplace**

FactSet AI-Ready Data is one of the listings in the Claude marketplace. It links Claude to FactSet's financial data and analytics, and it does so through a set of AI-powered tools. A user who wants the connection adds it by selecting the button labeled "Add to Claude" on the listing page, which opens in a new tab. The listing's own one-line summary reads "Access institutional-quality financial data and analytics."

Four kinds of FactSet material are named in the listing's description: global prices, fundamental analysis, earnings estimates and research insights. The stated purpose of bringing them into Claude is to enhance three kinds of work, namely financial analysis, earnings estimates and investment research. "Trusted" and "institutional-quality" are the listing's own words for the data.

Below the description comes a list of 24 tools. Their names follow a single convention: each one starts with the prefix "FactSet_", followed by a word, phrase or abbreviation. FactSet_GlobalPrices and FactSet_Fundamentals are two examples of the pattern.

Several tool names echo the wording of the description. FactSet_GlobalPrices matches "global prices," FactSet_Fundamentals resembles "fundamental analysis," and FactSet_EstimatesConsensus shares a word with "earnings estimates." The same list also contains FactSet_BondPrices, FactSet_Metrics and FactSet_Macroeconomics. These six names account for a quarter of the 24 tools offered through FactSet AI-Ready Data.